**Decision guide: does the Claude Code on Google Cloud cost webinar cover your question?**

The on-demand technical webinar "How to control costs and show ROI for Claude Code on Google Cloud," hosted on claude.com, is aimed at teams running Claude Code at scale. Such teams are eventually asked what Claude Code is costing them and whether its results are worth the investment. The cases below match common needs to the topics that the webinar lists.

**If you need to know how widely Claude Code is used,** the webinar covers measuring AI adoption across an organization. The measures it names include the number of active developers, session counts, and the ways teams are using skills and plugins.

**If you need to limit spending,** look to its best practices for controlling AI costs. These include spend caps at three levels: by user, by team and by organization.

**If you need to govern which models are available,** the same best practices include model access rules that are enforced centrally.

**If you need reported figures to match real activity,** the webinar addresses keeping cost and access data accurate at the infrastructure level. The goal is that the numbers a team reports reflect what is happening across every developer's session.

A team with several of these needs will find them all within this one webinar.